A team maintains a chess-coaching bot whose shared request builder switches on step-by-step reasoning with one older setting. They plan to point the same builder at a newer model and want to know where that setting still works.

The setting is extended thinking, which the Claude API turns on with `thinking.type: "enabled"`. It is accepted only on Claude 4.6 and earlier models and on Claude Mythos Preview, so the builder should send it only to those models. It is distinct from adaptive thinking, written in Python as `thinking={"type": "adaptive"}`.

The distinction also matters if the bot fills its prompt cache ahead of traffic with a `max_tokens: 0` pre-warm request. An adaptive setting can be copied into that request, while `thinking.type: "enabled"` alongside `max_tokens: 0` is rejected with an `invalid_request_error`.